**Questions and answers: checking on a running message batch with the Anthropic C# SDK**

*Where do the batch methods live?*
They sit under `client.Messages.Batches`, where `client` is an `AnthropicClient`. The statement `AnthropicClient client = new();` builds one. A batch is a group of message requests submitted together to the Message Batches API.

*How do I see what state my batch is in right now?*
Call `await client.Messages.Batches.Retrieve(batch.ID)`. It fetches the current state of the batch that has that ID.

*Which value tells me that processing is over?*
Compare `batch.ProcessingStatus` with `"ended"`. When the two are equal, the batch has finished processing.

*What does the waiting code look like?*
It polls, meaning that it asks again at intervals. This loop sleeps for 60 seconds, fetches the batch, and stores the fresh object back in `batch` so that the condition tests the latest status:

```csharp
while (batch.ProcessingStatus != "ended")
{
    await Task.Delay(TimeSpan.FromSeconds(60));
    batch = await client.Messages.Batches.Retrieve(batch.ID);
}
```

*What comes after the loop?*
Reading the results comes next. The method for that is `client.Messages.Batches.ResultsStreaming(batch.ID)`.

*Can I call a plain `Results` method?*
No. The C# SDK has no method named `Results` for message batches, and `ResultsStreaming` is the name to use. It is consumed with an asynchronous loop, and every item in the loop offers `CustomID` and `Result`:

```csharp
await foreach (var item in client.Messages.Batches.ResultsStreaming(batch.ID))
{
    Console.WriteLine(item.CustomID);
}
```